**The `disabled_reason` attribute of `anthropic_beta_organization_webhook`**

`disabled_reason` is a read-only String on the `anthropic_beta_organization_webhook` data source, which represents an organization-owned webhook endpoint in the Anthropic Terraform provider (public beta). It says why Anthropic disabled the endpoint automatically. The attribute is an empty string in two cases: when the endpoint is enabled, and when the user was the one who disabled it.